**`application` and `passthrough`: the two values behind `access_type` (Linked billing, beta)**

`access_type` sets the type of user profile that you create for a customer in Linked billing, the beta Claude Platform feature for billing Claude API requests to the customer's Claude organization. Omit the field, as Anthropic's samples do, and the result is an `application` profile. That default doesn't suit an organization that resells API access. A reseller has to include this in the request that creates the customer's profile:

```json
"access_type": "passthrough"
```